A technology journalist is drafting a piece on automated code checking and needs hard numbers. How much code does one of these AI reviewers actually read, and how many problems does it turn up?

Anthropic's case study of Greptile supplies two figures. Greptile, whose AI agents review pull requests (proposed changes to a codebase) and are built on the Claude Agent SDK, caught 1 million issues per month. It was also reviewing over a billion lines of code each month. Both are monthly figures reported in Anthropic's case study, so the journalist attributes them to it. The case study connects that volume to a business point: for a company reviewing so much code, being able to focus on domain expertise rather than infrastructure had become a strategic advantage for Greptile.